**Q: My week revolves around due dates and meetings, so before I add anything I'd like to know: does the Filevine connector give Claude something for deadlines or appointments?**

It has a tool for each. The Filevine API Connector, which connects Claude to Filevine through the Filevine API, lists these two among its tools:

```
get_deadlines_timely_calculations
get_fv_app_Appointments
```

The first, `get_deadlines_timely_calculations`, is for deadline calculations. The second, `get_fv_app_Appointments`, is for appointments. Both names start with `get_`, but only the appointments tool carries the `fv_app` segment that also appears in the connector's contact, document, folder and note tool names.